A developer at a solar-installation company exposes quoting routines to Claude through the company's own integration, and installers tap a button so that Claude stops asking before loading them. She is documenting what gets stored, and under whose key.

Her company uses Claude Enterprise with customer-managed encryption keys (CMEK), where its own key encrypts its data, but two records here stay under Anthropic's key. Both arise once an owner turns on skills from connectors.

The first is each connector's cached list of skills. It holds each skill's frontmatter, such as its name and description, plus the paths, sizes, and hashes of its files. The second is the saved approval created when a user selects **Always allow** to let Claude load a skill. Anthropic stores that choice for the user with the connector's ID and the skill's name and version.